**How to give each Claude Code self-hosted session its own container**

These steps apply to runners in Claude Code self-hosted environments (public beta, Team and Enterprise plans). A runner is the process on your infrastructure that executes Claude Code cloud sessions.

1. Start every runner process in a fresh container or VM, and arrange for that container or VM to be destroyed when the process exits.
2. Use these runner settings:

   ```
   --capacity 1
   --drain-grace-sec 0
   ```

   The drain grace of `0` is the default. With both values in place, a container serves exactly one session. If you raise the capacity or set a positive drain grace, one container serves multiple sessions from the same locked owner.
3. Discard the filesystem when a runner restarts. The one exception is the deliberate pre-warmed checkout setup. Never carry a filesystem from one owner to another.
4. Give each runner process a working directory that no other process on the host can read or write.
5. Make three things read-only to the session: the lifecycle hooks directory set by `--hooks-dir`, the wrapper script, and the host's `~/.claude/`. Either build them into the image or mount them read-only.

Step 1 also handles leftover processes. Suppose a session runs a shell command that starts a development server, the server daemonizes, and the command exits. When the runner later stops the session, it sends that server no signal, so the server keeps running. It ends when the container or VM is destroyed.